# Who runs what: dividing responsibility in Claude Managed Agents

Before adopting Claude Managed Agents, an engineering lead usually wants to know which parts the team operates and which parts Anthropic operates. The product is a hosted agent, so most of the operating work sits with Anthropic.

| Part | Standard setup | `self_hosted` environment |
|---|---|---|
| Agent loop | Anthropic | Anthropic |
| Place where tools execute | Sandboxed container provisioned by Anthropic | The developer's own worker |
| Agent config | Developer | Developer |
| Environment config | Developer | Developer |

**Anthropic's side.** Anthropic runs the agent loop, the sandbox and the infrastructure. For every session, meaning every run of the agent, it provisions a sandboxed container, and the agent's tools execute inside that container. The unit is the session: three runs of the same agent get a container each.

**The developer's side.** The job is to define the agent, which takes two configurations. The agent config says what the agent is, and the environment config says what sandbox it works in. A team does not write the loop that drives the agent.

**The exception.** The second row of the table is the one that can move. Choosing a `self_hosted` environment takes tool execution out of the Anthropic-provisioned container and puts it on a worker that the developer runs. The statement "tools execute in a per-session container from Anthropic" is therefore true only for environments that are not `self_hosted`, and anyone reasoning about where a tool such as `bash` ran should check the environment type first.